Research and verification are handled by separate agents when a DataHub connector is developed with Claude's DataHub Skills plugin. Extraction verification, capability checks and code quality gates are among the steps covered by the agent that runs provided validation scripts and reports on their output, `connector-validator`. Collecting documentation on a source system, locating similar connectors, identifying entity mappings and judging implementation complexity is the work of the other agent, `connector-researcher`.